**Seeing which Claude product drove a connector's usage**

An administrator on a Claude Enterprise plan may want to know whether a connector was used from chat, Claude Code or another surface. Adding the product dimension to the beta Get Connector Usage call in the Claude API breaks the results out that way:

```
GET /v1/organizations/analytics/connectors?group_by[]=product
```

Each grouped row then identifies the source of its activity in the `product` field. Rows from a request that does not group on this dimension leave `product` out, so code reading the response should treat it as optional. The API key must hold `read:analytics`.